**Q: Hit rate on our Claude prompt cache is well below what I expected. Before I rewrite the prompt, is there anything outside the prompt worth ruling out?**

Yes: find out whether the requests come from more than one workspace. On the Claude API, Claude Platform on AWS and Microsoft Foundry, caches are isolated per workspace. If several services send the same prompt from different workspaces, each workspace writes its own entry and can read only that entry, which lowers the hit rate even when the prompt is perfectly stable.

On Amazon Bedrock and Google Cloud the isolation scope is the organization instead. Once split traffic is ruled out, turn to the prompt itself and look for anything that changes the bytes before a `cache_control` breakpoint.